Kwame is writing a later step for his team's CI job and needs to know where the security scan leaves its output. He has also noticed that findings name files by short paths, and he wonders whether that is deliberate.

Both points are set by the ci-review skill of the Claude Security plugin for Claude Code, the scan that the plugin's GitHub Action runs. The skill reads a probe file, `.git/claude-security-probe.json`, whose `reports` value names a folder. The report directory goes in that folder, at this absolute path:

```
<reports>/CLAUDE-SECURITY-<ts>
```

The short paths are deliberate. The job shows the report's prose to people, in the review or on the job summary, so that prose must contain no absolute path of the machine. Each file is named from the repository root.